**Q: In long Claude Code sessions I'm constantly correcting its output and building on earlier work. Any guidance on doing both well?**

Anthropic's guide on scaling agentic coding addresses each. For corrections, it recommends specific feedback: "The error handling is too generic—add specific validation for email format and password length" guides better improvements than "fix the validation." For building on earlier work, it advises practicing context management, which means understanding what information Claude Code retains within a session and what needs to be re-stated. The guide says to reference previous work explicitly, as in "Using the authentication middleware from earlier, now add role-based permissions."